Writers using a greeting-card generator pick a model from a dropdown, and the developer wants a live size readout beside the text box. She began hand-coding which dropdown entries could show the readout and which should hide it.

On the Claude API that switch is unnecessary, because all active models support token counting through `messages/count_tokens`. The supported list includes `claude-fable-5-2`, `claude-mythos-5-2`, `claude-mythos-preview`, `claude-opus-5-6`, `claude-sonnet-5-6`, `claude-haiku-5-5`, `claude-haiku-4-5-20251001`, `claude-opus-4-8`, `claude-sonnet-4-6` and `claude-opus-4-5-20251101`, among others.

The readout passes the selected ID as `model` and counts again when the selection changes. Recounting matters because Claude 4.7 and later models and Claude Mythos Preview use a newer tokenizer that produces approximately 30 percent more tokens for the same text than earlier models. The statement about all active models applies to the Claude API; availability on cloud platforms is listed separately.